**The same question for several groups that don't depend on each other**

A strategy consultant named Olu needs a write-up of how a market shift affects four groups connected to a client. His script handles one group, waits for the answer, then starts the next, although no write-up needs anything from the others.

Parallelization is the fitting pattern. The Claude Cookbook notebook "Basic workflows" (Anthropic, December 19, 2024) defines it as distributing independent subtasks across multiple LLMs for concurrent processing. Its example is a stakeholder impact analysis, which processes several stakeholder groups concurrently with one shared prompt.

Independence is the condition. Olu's four write-ups qualify because each stands alone. If a step needed an earlier step's result, the notebook's prompt chaining pattern, which runs subtasks in sequence, would apply instead. The Python code for both is a sample that demonstrates the concept and is not production code.